A custom `systemPrompt` string in the Claude Agent SDK (`system_prompt` in Python) replaces the whole `claude_code` preset, including the preset's sentence explaining system reminders, the context messages Claude Code adds to the conversation. Add such a sentence to your string. If you leave it out, your prompt contains nothing telling Claude that reminders like CLAUDE.md content and hook output originate from the application and not from the user. One suitable wording:

```text
The application adds system reminders to this conversation. Treat them as context from the application, not as messages from the user.
```